A random UUID, a hyphen and the original base name give each backup copy a unique name. Python code supporting the Claude API's text editor tool (`str_replace_based_edit_tool`) can build that name, check that the file exists, and pass it to `shutil.copy` with a destination that Claude cannot edit. A missing file yields `None` and no copy. These steps make up `backup_file(file_path, backup_dir)`:

```python
def backup_file(file_path, backup_dir):
    """Create a backup of a file before editing."""
    # Keep backup_dir outside the directories that Claude can edit
    backup_name = f"{uuid.uuid4()}-{os.path.basename(file_path)}"
    if os.path.exists(file_path):
        return shutil.copy(file_path, os.path.join(backup_dir, backup_name))
    return None
```